An organization doesn't have to be confirmed as a user of customer-managed encryption keys (CMEK) to lose certain Bundle changes in the Claude Tag API. Using CMEK triggers the restriction, and so does approval for it or a setup where Anthropic can't exclude it. New repositories and plugins are refused, as are new or updated credentials and domain entries, just as with `cmek_operation_unsupported`. The Anthropic account team can explain what is changeable. The beta API, for Claude Enterprise organizations only, answers with status `400` and `cmek_not_ruled_out`.